The campaign-plan skill in Anthropic's marketing plugin, which generates campaign briefs that include a content calendar, recommends leaving 20% of calendar slots open. Those unfilled slots are meant for reactive or opportunistic content. The recommendation is the sixth and last step of the skill's Calendar Planning Process, labeled "Build in flexibility".